Claude Owners and IT or security teams sometimes need to check how closely their organization's Claude setup follows what Anthropic recommends, without reviewing chats, Claude Cowork, and Claude Code separately. On Claude Enterprise, one page in Organization settings sets the organization's settings for all three against Anthropic's recommended configuration. That page, built for the people who own and review the configuration, is called the security center.